Plugin marketplace control is a group of five keys in Claude Code managed settings, the policy an organization deploys to developers. `strictKnownMarketplaces` and `blockedMarketplaces` restrict which marketplace sources users can add and install from. `disableSideloadFlags` rejects the CLI flags that sideload plugins, agents, and MCP servers for a single run. `disableCommandPluginSources` blocks `command` plugin sources, and `pluginSuggestionMarketplaces` allowlists the marketplaces whose plugins can be suggested in the terminal.